Every tool on a parking-garage MCP (Model Context Protocol) server has an extra argument for a made-up request number, added only so that the server's traces can be matched to Claude's later.

The Claude API already supplies that link as OpenTelemetry trace context. It sends a W3C `traceparent` in `params._meta` of MCP requests such as `tools/call`. When the server uses that value as the parent of its own spans, they appear under the API's spans. In a `tools/call` request, the value references the MCP client span. The developer can drop the extra argument and read the `traceparent` from `params._meta` instead. This works for servers connected with the Messages API's MCP connector or the Managed Agents MCP connector. The API includes the value when the request has a `traceparent` header or when a destination, a registered trace endpoint, receives the request's spans.